The Chargebee plugin for Claude lets users put billing questions to Claude in natural language, and its Claude marketplace listing says the answers come back immediately. The listing offers five example topics. They are renewal risk, payment failure patterns, credit note gaps, LTV by billing cadence, and trial conversion.